**How should I start a loop that tracks workflow runs, and does an error event close a run?**

*Python SDK, Managed Agents. I currently send the message, then open the stream, and drop runs on `workflow_run.error`.*

Change both. In Claude Managed Agents (beta), open the event stream first and send the `user.message` afterwards. A dynamic workflow run lasts from `workflow_run.created` to `workflow_run.status_ended`; `workflow_run.error` is not the end of a run, so keep tracking it.

```python
open_runs: set[str] = set()
with client.beta.sessions.events.stream(session.id) as stream:
    client.beta.sessions.events.send(
        session.id,
        events=[{"type": "user.message", "content": [{"type": "text", "text": task}]}],
    )
    for event in stream:
        match event.type:
            case "workflow_run.created":
                open_runs.add(event.workflow_run_id)
            case "workflow_run.status_ended":
                open_runs.discard(event.workflow_run_id)
```

Here `task` is the text of your request. The snippet shows tracking only; add exit conditions and tool handling.